An audio-drama studio likes the scripts it gets from Claude Fable 5.1 but hasn't settled how it will reach Claude on AWS. Episodes often end mid-scene, and the engineer doesn't want the hosting decision to rule out finishing them properly.

The feature she needs is Resumable Messages, a beta enabled with the header `resumption-2026-10-08`. A long response pauses with a resumption token, and sending the complete blocks back with that token lets the turn continue. Claude Fable 5.1 keeps every AWS option open, and so does Claude Fable 5. Both are listed on Amazon Bedrock, on Amazon Bedrock (bedrock-runtime) and on Claude Platform on AWS. The conditions differ by route: the two Bedrock offerings exclude AWS GovCloud, and bedrock-runtime supports the feature through InvokeModel only, not through Converse.